Reaching NOPAT, or net operating profit after tax, takes a fixed chain of steps in a discounted cash flow (DCF) income statement: subtract taxes from EBIT, where taxes are EBIT multiplied by the tax rate and EBIT is gross profit less total operating expenses. Those expenses are three lines, S&M, R&D and G&A, each calculated from revenue with formulas such as `=E29*0.12` for R&D, row 29 being Revenue. Revenue and Gross Profit head the statement. This template appears in the dcf-model skill of Anthropic's financial-services repository.